A hotel lobby kiosk speaks Claude's reply aloud as it arrives, and its event handler keeps only the text pieces, discarding the opening event as boilerplate. The developer sends the beta header `thinking-binding-controls-2026-08-01` but never sees a report of discarded reasoning.

That report is the `input_transformations` array, which lists `thinking` blocks that were dropped or failed a check on models such as Claude Haiku 5.5. In a streamed Messages API response it arrives on the `message` object inside the `message_start` event, the one the kiosk throws away. In Python, with `event` as a parsed stream event of that kind:

```python
entries = event["message"].get("input_transformations")
```

The array appears again in the final `message_delta` only after a mid-stream server-side model fallback. The handler should read it at `message_start` and also look for it in the last `message_delta`.